**Q: Our Windows managed settings for Claude Code live in `C:\ProgramData\ClaudeCode`. That's still the right folder, isn't it?**

That location was marked for removal. Claude Code 2.0.58, released December 3, 2025, changed managed settings on Windows to prefer this folder if it exists:

```
C:\Program Files\ClaudeCode
```

The same release announced that support for `C:\ProgramData\ClaudeCode` would be removed in a future version, without naming which one. Note the condition on the change: the preference applied when `C:\Program Files\ClaudeCode` existed. Given the removal notice, the Program Files folder is the one to use for Windows managed settings.